**Q: Accessibility in a design-handoff spec: what's covered?**

Four items, according to the `design-handoff` skill in the design plugin of Anthropic's anthropics/knowledge-work-plugins repository. The accessibility part of a developer handoff should state the focus order, meaning the sequence in which elements receive focus. It should list ARIA labels and roles, the attributes that describe elements to assistive technology. Keyboard interactions are the third item, and screen reader announcements are the fourth. The skill's output template also ends with an "Accessibility Notes" section, with placeholders for focus order, the ARIA labels needed and keyboard interactions.